**Rivet in the Zoom Plugin for Claude**

Rivet, also called the Zoom Rivet SDK, is a server-side framework for Zoom integrations in JavaScript/TypeScript. That description comes from the `rivet-sdk` skill of the Zoom plugin, a partner-built Claude plugin kept in Anthropic's `knowledge-work-plugins` repository on GitHub. The definition fixes two things about Rivet: it belongs on the server side of an integration, and its languages are JavaScript and TypeScript.

The Zoom plugin as a whole is meant for planning, building and debugging Zoom integrations. According to its README, it helps choose the right Zoom surface, shape implementations, debug failures and route into the right Zoom references without making the user read the whole doc tree first.

Rivet's overview file is `partner-built/zoom-plugin/skills/rivet-sdk/rivet-sdk.md`, titled "Zoom Rivet SDK (Overview)". It is short, and it sends readers to `SKILL.md` in the same folder for full documentation and navigation. It also carries seven quick links, spread across five subfolders:

| Document | Path |
|---|---|
| Architecture and Lifecycle | `concepts/architecture-and-lifecycle.md` |
| High-Level Scenarios | `scenarios/high-level-scenarios.md` |
| Getting Started Pattern | `examples/getting-started-pattern.md` |
| Multi-Client Pattern | `examples/multi-client-pattern.md` |
| Reference Map | `references/rivet-reference-map.md` |
| Sample Validation | `references/samples-validation.md` |
| Common Issues | `troubleshooting/common-issues.md` |

The `examples/` and `references/` folders each account for two of the links, while `concepts/`, `scenarios/` and `troubleshooting/` account for one apiece.